**Finance wants a number. Our Managed Agents deployment runs weekly with a budget amount of "2000". What's the most four runs could cost?**

About $80 USD, because the budget applies per run. On a scheduled deployment (Claude Managed Agents, beta), the optional `budget` object has the same shape as a session budget, and its amount is in cents, so `"2000"` is $20. The deployment copies that cap onto each session it starts. Every run can therefore spend up to about $20 on its own, and four runs can each reach that figure. There is no cumulative ceiling shared across runs.

You can supply `budget` when creating the deployment or add it later with an update, so lowering the per-run figure doesn't require a new deployment.